**Reviewing the harness for a Claude API classification eval. Infra errors get graded as fails, and a missing answer is counted as "negative." Minor cleanup or headline finding?**

Headline findings, both of them. An eval audit has two severity levels: defects likely to make the numbers actively misleading, and issues that add noise or limit generality without flipping conclusions. Infrastructure errors scored as failures and "no answer" conflated with "negative" are in the first group, so they open the report. Cite the file, function, case ID or transcript line where each occurs, explain why it might matter, and propose one concrete change. Where the fix is small, such as adding a `status` field, offer to make it yourself.